When a Dart developer creates new logic or fixes a bug, unit tests help keep the code correct and free of regressions. The official Claude plugin for Dart and Flutter has a skill meant for those two situations, which writes tests for functions, methods and classes with `package:test` and organizes them. That skill in the Dart and Flutter plugin is called `dart-add-unit-test`.